**Q: I expected to pass the model, prompt and token limit to `client.Messages.New` as separate arguments. What does the Go method actually take?**

It takes a context first and a parameters struct second. In the Anthropic SDK for Go, the second argument to `client.Messages.New` is an `anthropic.MessageNewParams` value, and the request settings are fields of that struct rather than positional arguments. A basic request to the Claude API fills in three of them, `MaxTokens`, `Messages` and `Model`:

```go
message, err := client.Messages.New(context.TODO(), anthropic.MessageNewParams{
	MaxTokens: 1024,
	Messages: []anthropic.MessageParam{
		anthropic.NewUserMessage(anthropic.NewTextBlock("What is a quaternion?")),
	},
	Model: anthropic.ModelClaudeOpus5_6,
})
```

Here `context.TODO()`, from Go's `context` package, supplies the first argument, and `client` was created earlier with `anthropic.NewClient`.